An IT administrator supports three groups that reach Claude in different ways. One uses a paid plan, another has an Anthropic API key, and a third goes through Amazon Bedrock. All three want to run large jobs in which many agents work from one scripted plan, and she needs to know who has access.

The feature is dynamic workflows in Claude Code, where Claude writes a JavaScript orchestration script that a background runtime executes to spawn subagents. Dynamic workflows are available:

- on all paid plans
- with Anthropic API access
- on Amazon Bedrock
- on Google Cloud's Agent Platform
- on Microsoft Foundry

All three of her groups are covered. Each also needs Claude Code CLI v2.1.154 or later, which the Python package `claude-agent-sdk` bundles from version 0.2.90. The dynamic workflows documentation has the current availability details.